Scattered `console.log` lines surround every Claude call in a crossword-clue generator, and its author is tired of adding them by hand. She has no monitoring server and only wants a record of each call to appear in her terminal.

OpenTelemetry tracing in the Anthropic TypeScript SDK covers this. The SDK produces spans (timed records of operations), and a tracer provider decides where they go. A provider from `@opentelemetry/sdk-trace` that pairs a `SimpleSpanProcessor` with a `ConsoleSpanExporter` prints each span to the console.

```typescript
import { trace } from "@opentelemetry/api";
import {
  ConsoleSpanExporter,
  SimpleSpanProcessor,
  TracerProvider,
} from "@opentelemetry/sdk-trace";

const provider = new TracerProvider({
  spanProcessors: [new SimpleSpanProcessor({ exporter: new ConsoleSpanExporter() })],
});
trace.setGlobalTracerProvider(provider);
```

The exporter is passed inside an options object, as `{ exporter: ... }`. These lines must run before the first SDK call that she wants traced.